Pacific Northwest National Laboratory partnered with Anthropic on work concerning critical infrastructure. The partnership explored how AI can help defenders find and fix vulnerabilities before attackers do. Anthropic described it in "Experimenting with AI to Defend Critical Infrastructure," an article dated January 8, 2026.